Before choosing any tools, a security architect at a game studio wants to write down what can go wrong when agents produce most of the code. His first draft says only "AI risk," which is too vague to design against.

Jason Clinton, Anthropic's Deputy CISO, named three specific threats in his July 21, 2026 article about securing Anthropic's software development lifecycle (SDLC):

1. A compromised or prompt-injected agent introducing a malicious change. Prompt injection means instructions carried in untrusted input that the agent reads.
2. Supply-chain and dependency poisoning that an agent ingests as trusted input.
3. The more familiar classes of application vulnerability, now arriving at higher volume.

Clinton states that every control described in the article maps to at least one of these three. The architect can apply the same test by asking which threat each proposed control addresses.